**Stopping members from running cluster code unconfined**

Tomasz owns a Team organization for a climate modeling group that shares a Slurm cluster. He has been emailing reminders asking people not to let Claude's code run without restrictions there.

A managed setting replaces the reminders. Claude Science runs code on machines connected with remote control inside a sandbox, which limits the files and sites the code can reach. By default, Team and Enterprise members who connect with remote control (Claude Code 2.1.347 or later) can turn that sandbox off or allow Slurm jobs outside it. An Owner blocks both by adding this in **Organization settings > Claude Code > Managed settings**:

```json
"remoteTools": { "allowWithoutSandbox": false }
```

Settings saved on that page replace most Claude Code settings deployed to devices, so Tomasz must copy those existing settings in too.